Priyanka opened a pull request for a mobile app last week, while her team was only trying out its new approval gate. The trial has ended, and her pull request now has no verdict. She also turned on auto-merge days ago and half forgot about it.

Her check is **Claude Approvals**, which reports who still has to approve a GitHub pull request. The trial was observe mode, in which the check ends neutral. The title now says **Observe mode ended: not evaluated yet**, and an evaluation takes either a new commit or a rerun. With write access, she can request the rerun in a new comment, with the command alone on the first line:

```
@claude approvals rerun
```

Classifiers can run again on a rerun and are billed. She should also be ready for the result: if the check passes, a pull request with auto-merge on can merge at once.